Priya maintains a shared set of Claude plugins for her agency's front-end developers. She wants to know which kinds of requests are tied to the guidance on putting video meetings into web pages, so she can tell the team.

The answer is in the front matter of the `zoom-meeting-sdk-web` skill, part of the partner-built Zoom plugin in anthropics/knowledge-work-plugins. The skill is marked `user-invocable: false` and declares these trigger phrases:

```yaml
user-invocable: false
triggers:
  - "embed meeting web"
  - "meeting in react"
  - "meeting in nextjs"
  - "meeting in vue"
  - "meeting in angular"
  - "component view"
  - "client view"
  - "web meeting sdk"
  - "javascript meeting"
  - "sharedarraybuffer"
```

The list names four frameworks (React, Next.js, Vue and Angular), both integration options of the Zoom Meeting SDK for Web (Client View and Component View), and SharedArrayBuffer, which HD video requires.